Some rows crash the leaderboard that a cybersecurity startup built to show which engineers ask Claude for help most. The code reads the owner's ID from each cloud conversation, and for some conversations begun in Slack there is no owner object at all.

Those rows are agent-owned remote sessions in the Compliance API, such as a Claude Tag session started by a Slack mention. On them, `user` is `null` and `agent_id` holds the agent's ID, which has the prefix `cagt_`. The person who started the session appears in `started_by_user`, but only when one is recorded, so that field can also be `null` on a Claude Tag session.

The developer credits `user` when it is present, falls back to `started_by_user`, and otherwise files the row as unattributed under its `agent_id`. The list, `GET /v1/compliance/apps/sessions/remote`, requires Claude Enterprise and a Compliance Access Key scoped `read:compliance_user_data`.